**`inferenceVertexProjectId` and `inferenceVertexWorkforceUserProject`**

`inferenceVertexProjectId` and `inferenceVertexWorkforceUserProject` changed for third-party (3P) deployments in Claude Desktop v1.40609.0 (2026-08-27). Both had to match the Google Cloud project format. A value delivered by a bootstrap URL that the user had configured themselves, in Settings or a local configuration file, needed that user's approval before taking effect, and declining quit the app. Since the project ID is required, each such Vertex install prompted once after updating. No prompt appeared for values delivered through device management, or by a bootstrap URL that device management set or that `trustBootstrapDelivery: true` covered.